**Reading and patching Sandboxes without creating them**

On the claim path, `cma-dispatcher` creates a SandboxClaim for each CMA session rather than a Sandbox, yet it still has to read Sandbox objects and patch them to suspend and resume. An operator running Anthropic's dispatcher with `-claim-mode sandbox_claim` covers this with a namespaced Role rule granting get, list, watch and patch. That rule names the resource `sandboxes` and the API group `agents.x-k8s.io`, which differs from the `extensions.agents.x-k8s.io` group that holds `sandboxclaims`.